For a seminar paper, a business school student is asking whether a company's earlier experience with change shapes how it takes up AI. He needs a case in which the adoption is explicitly tied to what the company built up beforehand.

Anthropic's customer case study on Travelers, "Deepening risk expertise through AI," makes that link. It says that over the past decade Travelers developed an innovation skill set, and it calls that skill set a competitive advantage. Travelers is now, in the case study's words, "bringing all that hard-won know-how to deploy AI broadly and strategically across its business." The deployment includes Claude assistants, which went to nearly 10,000 employees in January 2026 and later to nearly 25,000.

The student presents the decade-long advantage as Anthropic's characterization of Travelers and quotes it with that attribution.